Negative triggers are statements in a Claude skill's description that say when the skill should not be used. Anthropic's "The Complete Guide to Building Skills for Claude" lists adding them as one fix for a skill that loads for unrelated queries. Its example covers advanced CSV analysis and then excludes simple exploration, pointing to another skill:

```yaml
description: Advanced data analysis for CSV files. Use for statistical modeling, regression, clustering. Do NOT use for simple data exploration (use data-viz skill instead).
```